**The last check before the client sees it**

Kofi leads sales at a payroll services firm. His Google Drive holds three years of pricing sheets and two drafts of the same case study. Claude, using the Google Drive integration, has just turned his files into a polished proposal deck, and he is tempted to email it right away.

One step remains. Claude pulls figures from several documents at once when it builds a proposal deck, so a pricing line or a case study statistic can come from an older version of a file.

Before the deck goes to the client, Kofi opens the original documents in Drive and verifies the pricing slide against them. He does the same for every quoted result, such as a percentage improvement credited to a past customer. If a figure is outdated, he gives Claude the correction in the same conversation.